Suppose your project starts with `yarn dev` but the preview in Claude Desktop's Code tab runs `npm run dev`. You change the command, and the port if needed, in a configuration such as this one:

```json
{
  "version": "0.0.1",
  "configurations": [
    {
      "name": "my-app",
      "runtimeExecutable": "yarn",
      "runtimeArgs": ["dev"],
      "port": 3000
    }
  ]
}
```

Comments are allowed, since the format is JSON with comments. The file that holds these settings is `.claude/launch.json`.